Working from a copy of Anthropic's qualifying-customer list saved a while ago, a partnerships coordinator at a fitness-studio booking platform confirms that a gym chain is on it. In the Claude Console, the version he used isn't among the choices.

This happens while offering Enterprise Frontier Safeguards (EFS) to customers. When the version a customer was matched against isn't offered under **Eligibility list version**, the first step is to match the customer against the newest EFS eligibility list. The Console has no download for that list, so it comes through the API, or from the Anthropic account team as a CSV file if the platform can't use the API.

A teammate reports a separate gap: the **Programs** page shows no **Configure** control. For that one, check the organization's access to EFS.